`claude-3-7-sonnet-20250219` (Claude Sonnet 3.7) and `claude-3-5-haiku-20241022` (Claude Haiku 3.5) were both retired on February 19, 2026, with different scope. All requests to Claude Sonnet 3.7 began returning an error. Claude Haiku 3.5 returned an error on the Claude API but remained available on Amazon Bedrock and Google Cloud. Anthropic recommended upgrading to Claude Sonnet 4.6 and Claude Haiku 4.5 respectively. Researchers could request ongoing access through the External Researcher Access Program.